Three reference images shown together after a parallel batch of edits is a pattern to avoid when a video has several segments. One segment is handled at a time instead: its reference image is edited with Nano Banana, displayed, approved by the user and rendered in Seedance before work on the following segment's edit begins. This per-segment pause is prescribed to Claude by the confirmation rules of the QuickDesign skill, found in the anthropics/claude-plugins-community repository.